# Worked example: screening three candidate agents with the Agent SDK workshop's test

Anthropic's Agent SDK workshop (anthropics/agent-sdk-workshop) gives three criteria for picking an agent to build. A human should currently do the job, so that you can recognize good output. The data should exist where tools can reach it, such as a doc, a database or an API. The job should involve a judgment call, meaning that the agent weighs evidence and decides something instead of only retrieving. The advice is to build an idea that meets all three.

Suppose a small company applies the test to three ideas from the workshop.

**Deal desk.** This agent reviews contract terms against standard policy and flags deviations. An operations manager does that review today, the policy is written down, and deciding what counts as a deviation takes judgment. All three criteria hold. The existing tool library covers it through the `knowledge` and `support` tool categories, with `verifier` and `classifier` as sub-agents (helper agents).

**QBR prep.** This agent gathers account data and a playbook, then drafts the narrative for a QBR (quarterly business review). Account managers write these now and must decide what the data means, but this company has no playbook yet. The data criterion fails until one is written. After that, the idea maps to `support`, `knowledge` and `memory`, with `researcher` and `writer`.

**Spend analyzer.** A finance analyst studies the cloud bills each month, and the figures exist, but the library has no tool that reaches them. The workshop lists the missing tool as `get_cloud_costs`, for AWS Cost Explorer or GCP Billing. The Code reviewer idea is in the same position, lacking `get_pr_diff` for the GitHub API.

The company starts with the Deal desk.